**Managed status after setting an artifact app policy key**

Setting any device policy (MDM) key for artifact apps (beta) marks the computer as managed for Claude Desktop. That status has effects beyond the feature the key controls. Among other changes, it hides the Release channel setting, and it turns off some features, such as WSL sessions, unless the admin allows them. A single key is enough to trigger it.